# FAQ: ended, suspended and lossy webhook subscriptions in MCP Events

These answers follow the MCP Events extension (SEP-3415, created 2026-10-05, Final).

**How does a client hear that its webhook subscription is gone?**
The server POSTs a control envelope, a message about the subscription rather than an event, to the callback URL: `{"type":"terminated","error":{"code":...,"message":...,"data":...}}`. Revoked authorization is one cause. At that point the subscription no longer exists on the server.

**The envelope goes to the endpoint. How does it reach the client?**
The endpoint MUST relay `terminated` and `gap` envelopes using the same channel it uses for events. The third type, `verification`, is the exception: the endpoint answers it in its HTTP response, does not forward it, and the client reads the outcome in the `events/subscribe` result.

**Can a receiver authenticate an envelope and drop duplicates?**
Yes. Envelopes are signed and have the headers that events have, namely the Standard Webhooks headers and `X-MCP-Subscription-Id`. Their `webhook-id` is unique per message, formatted `msg_<type>_<random>`, so retries can be deduplicated.

**Is `deliveryStatus.active: false` the same as termination?**
No. The optional `deliveryStatus` object can appear when `events/subscribe` refreshes a subscription, and `active` states whether events are being delivered. `false` shows that the server suspended retries after repeated failures, and the refresh that returned it has already reactivated delivery.

**Does `throttled: true` mean events were lost?**
It does not. `throttled` and `retryAfterMs` are advisory fields about delay, and servers that do not rate-limit outbound deliveries never include them. When throttling skips events outright, the server reports a gap, through a `gap` envelope or `truncated: true`.